**Showing revenue by product as stacked areas**

For an equity research report that needs revenue split by product over time, Anthropic's initiating-coverage skill (equity-research plugin, `anthropics/financial-services` repository) layers one area per product with matplotlib's `ax.stackplot`. It passes `years` and four lists, `product_a` through `product_d`, together with `labels`, `colors` and `alpha=0.8`. The figure measures 10 by 6, with years along the horizontal axis and revenue in millions of dollars on the vertical. This is chart 03 of Task 4, saved under the name `chart_03_revenue_by_product_stacked_area.png`.

```python
ax.set_xlabel('Year', fontsize=12, fontweight='bold')
ax.set_ylabel('Revenue ($M)', fontsize=12, fontweight='bold')
ax.set_title('Figure 3 - Revenue by Product/Segment (2020-2029E)',
             fontsize=14, fontweight='bold', pad=20)
```